Before her team's booking app takes its first real traffic, Amara, the tech lead, wants a brief list of safe coding habits that reviewers can check on every change.

The made-up `code-quality` plugin, the standard example in the plugin-structure skill of plugin-dev (GitHub repository anthropics/claude-plugins-official), has one. Its sample `code-standards` skill, a set of coding rules for a Claude Code plugin, lists five security practices in `SKILL.md`. Code should validate all external input, sanitize data before output, use parameterized queries, never log sensitive information, and keep dependencies updated.

In the example plugin, the `code-reviewer` agent is described as automatically loading the `code-standards` skill for project-specific guidelines, so these practices sit among the standards it reviews against. Amara can copy the five items under a "Security Practices" heading in her own skill.